Gumloop lists "Self improvement" among the capabilities of its AI agent platform on the Claude Marketplace. The feature has two parts, as the listing describes it. Agents review their own runs and improve how they work, and users can score those runs against standards that they set themselves. Both claims come from Gumloop's listing.